Bounteous, CI&T and Entelect are Preferred partners in the Claude Service partners directory. Bounteous describes itself as a global AI services firm with more than 5,000 team members worldwide. CI&T cites 30+ years of experience, 8,000+ employees, 25+ countries and 100+ major companies served. Entelect says it helps CIOs (chief information officers) and technology leaders establish the strategy, governance and implementation of AI applied engineering within their teams.